A mapping-software team wants Claude to reach only the repositories and websites listed in its configuration repository. Manual edits to Claude's Slack settings are already blocked, so the developer considers dropping the nightly job that looks for differences.

The job should stay. Claude Tag read-only mode, the organization setting that refuses most manual changes in claude.ai and Slack, still allows some changes to Claude Tag Bundles. Bundles give Claude access to things such as repositories, so people can widen Claude's access even with the mode on.

The pipeline, meaning the scripts or Terraform configuration that call the Claude Tag API (beta, Claude Enterprise organizations only), can compare these parts of each Bundle with what it set:

- repositories
- plugins
- credentials
- domains

This comparison catches some of the allowed changes, so a clean result does not prove that nothing changed.